Granting someone `developer` or `billing` through the Admin API makes sense only in a Claude Console organization, because those two belong to the Console role set. An organization on Claude Enterprise works with different roles, and API role assignment is limited to a pair of them. Onboarding code for such an organization therefore picks between `user` and `managed`, the two values the API is able to assign on Claude Enterprise.